**Q: My understanding is that with computer use, Claude connects to my machine and takes over the mouse and keyboard. Correct?**

That's not how it works. In computer use, Claude does not directly control a computer. When it decides to interact with one, it sends a tool use request, the same kind of message it sends for any other tool. Your server receives the request and executes the corresponding action, whether that is clicking a button, typing text or taking a screenshot. The developer's infrastructure is what translates Claude's requests into actual computer interactions. In Anthropic's reference implementation, those actions are carried out in a containerized environment: a Docker container running Firefox.